**Q: How does Chronograph's Customer Success team use Claude? A concrete example would help.**

According to Anthropic's case study, the team at Chronograph, a private equity portfolio monitoring platform, maintains proactive client management at scale by bringing four kinds of information into Claude's context windows: internal notes, email context, CRM data and product usage metadata.

The case study's example involves a junior Client Management team member. Within two weeks of starting, this person successfully explained Chronograph's GraphQL API to a client. They combined client context from HubSpot MCP, internal documentation from Notion MCP and Claude's understanding of GraphQL. MCP is the Model Context Protocol, which connects business systems such as HubSpot and Notion to Claude.